When Claude makes files or runs code for members of a HIPAA-ready Claude Enterprise organization, that work can fall under Anthropic's Business Associate Agreement (BAA), provided the Primary Owner has turned on HIPAA compliance and accepted a version of the agreement after December 2, 2025. Reaching the network or using external websites is not part of what the BAA covers. The Eligible Service that carries this exclusion is file creation and code execution.